# Code review: a Claude Code launcher that forgot its own arguments

**Context.** The change sets `CLAUDE_CODE_PROCESS_WRAPPER` to `/opt/corp/launcher --profile cc`. That variable makes Claude Code (v2.1.208 or later, and not on Windows, where it is ignored) start its own processes, such as the background service and agent view sessions, through the named launcher script.

**Submitted script:**

```bash
#!/bin/sh
profile="$2"
# Your organization's setup for "$profile".
exec "$@"
```

**Blocking comment.** The script reads the profile name but leaves both launcher arguments in place. Claude Code hands the launcher its command as separate argv tokens meant for `exec`, and any arguments written after the launcher's path come ahead of those tokens. At the last line, `"$@"` therefore still begins with `--profile cc` rather than with the Claude Code command. The script has to take those two leading arguments off first.

**Requested version:**

```bash
#!/bin/sh
if [ "$1" = "--profile" ]; then
  profile="$2"
  shift 2
fi
# Your organization's setup for "$profile".
exec "$@"
```

The order inside the `if` matters: the profile name is saved from `$2` before `shift 2` discards the flag and its value.

**What to keep as it is.** The final `exec "$@"` is right. A launcher that forks a child and exits leaves an orphaned Claude Code process that the background service can't track. Beyond the launcher's own arguments, don't remove, reorder or add to anything in the list, because Claude Code's arguments must reach `exec` as they arrived. Keep the setup step short too, since the launcher should reach `exec` within about three seconds each time it runs.